"Use this Mac from your other devices," in Settings > This Mac of Claude Duet for Mac, lets a person use the Mac's apps and folders from their phone. Computer use (beta) must be allowed there too. One Mac can be used at a time. It must be awake with Claude Duet open, and unlocked to use apps. Keeping it available requires confirming it's you on the Mac every 18 hours. On Team and Enterprise plans, the organization must also have Remote Control (a Claude Code setting that's off by default) and Computer access turned on.